Three kinds of flag in a multi-model Claude conversation may hide no real problem. A flag on the first switch needs the preserved-thinking probe to confirm it, as does one on a return that replays new thinking blocks from the other model, since the Claude API may accept both requests. A flag caused solely by `role: "system"` messages left out for a model that rejects them can be dismissed. The tool that raises them, mostly unaware of which models read whose blocks, is `prefix_diff.py`.